`helm upgrade`, run once in its usual form for the server, leaves autoscaled servers at zero replicas if they had been stopped. This applies to self-hosted Claude Managed Agents on Kubernetes when autoscaled servers are stopped for an upgrade, a rollback or a restore. Starting them takes two consecutive runs: one with `--set server.autoscaling.enabled=false --set server.replicas=2` added, then, once the servers are ready, one without those options.